**Q: I saved the Stripe connector in Claude Tag. Is there a second piece I'm supposed to install?**

A: Yes, pair the connector with the Stripe plugin from Anthropic's plugin marketplace. The two do different jobs: the connector holds Claude's Stripe credential and the allowed website `api.stripe.com`, while the plugin is there so that Claude knows how to call the Stripe API. You add the plugin in the Claude Tag admin settings on the **Skills and plugins** tab, at https://claude.ai/admin-settings/claude-tag?access=plugins. That is a different tab from **Claude's connectors**, where you added the Stripe connector itself.